An accounting firm's automation creates one Slack channel per client engagement and assumes that it is the only thing that ever registers those channels with Claude. Then its reconciliation job finds registered channels it never touched.

Three routes lead to a set-up channel, one for which Claude Tag holds a settings record:

- A person sets it up in claude.ai.
- Claude is first used in it, which usually happens when a person adds Claude to the channel in Slack.
- Code calls Set Up Slack Channel in the Claude Tag API, which requires Slack's own workspace and channel IDs.

The automation uses only the third route. A partner who added Claude in Slack, or someone who set the channel up in claude.ai, accounts for the extras. The job should treat unknown records as normal. The Claude Tag API is in beta and limited to Claude Enterprise organizations.